**Update External Key on Claude Platform on AWS**

Update External Key on Claude Platform on AWS uses the regional host `aws-external-anthropic.$AWS_REGION.api.aws`. The curl request is signed with `--aws-sigv4` and passes the AWS access key ID and secret through `--user`. It also sends the session token in `x-amz-security-token` and the workspace ID in `anthropic-workspace-id`, plus the content type and version headers.

```bash
curl https://aws-external-anthropic.$AWS_REGION.api.aws/v1/organizations/external_keys/$EXTERNAL_KEY_ID \
    -H 'Content-Type: application/json' \
    -H 'anthropic-version: 2026-10-21' \
    --aws-sigv4 "aws:amz:$AWS_REGION:aws-external-anthropic" \
    --user "$AWS_ACCESS_KEY_ID:$AWS_SECRET_ACCESS_KEY" \
    -H "x-amz-security-token: $AWS_SESSION_TOKEN" \
    -H "anthropic-workspace-id: $ANTHROPIC_AWS_WORKSPACE_ID" \
    -d '{}'
```